`beta:` is the prefix under which the Anthropic CLI (`ant`) places the Claude API's beta resources: agents, sessions, environments, deployments, vaults and memory stores. For these commands the CLI sends the correct `anthropic-beta` header on its own, so you do not pass it yourself. The `--beta <header>` flag is there for the case where you want to override that header.

```sh
ant beta:agents retrieve --agent-id agent_01...
ant beta:sessions:events list --session-id session_01...
```